# FAQ: coming to Claude Managed Agents on Amazon Bedrock from the Claude API

**Is this the same service that I call on the Claude API?**
It is Claude Managed Agents, but on Amazon Bedrock the operator is AWS, and AWS also bills for it. The offering is in beta. Your requests go to Amazon Bedrock, and you sign them with your AWS credentials.

**Can I follow the general Claude Managed Agents guides step by step?**
Not without checking first. Those guides are written for the Claude API, so some of their instructions don't carry over as written. Read the list of Amazon Bedrock differences before you apply a guide.

**Where do my agent's built-in tools execute?**
The built-in tools, known together as the agent toolset, run in a sandbox that you provide. That sandbox is either in your own AWS account or on your own machine.

**Do I have to commit to one sandbox location for an agent?**
No. The sandbox is picked each time you create a session. One session can run its tools in your AWS account while another runs them on your machine.

**Is there a separate SDK package to download?**
No. The packages that you install for Claude in Amazon Bedrock already contain the client for Claude Managed Agents. Install the latest version with the same commands, or, if the SDK is already in your project, upgrade it with your package manager.

**What if my project doesn't use an SDK at all?**
Call the REST API directly. AWS's guide to Claude Managed Agents links to the REST API reference, and the same guide covers setting up your AWS account, your IAM roles and the sandbox.